**Q: Getting HTTP 400 when removing a service account from an old workspace. Why?**

Check whether that workspace has been archived. The Remove Workspace From Service Account endpoint of the Claude API's beta organization API returns 400 when the target workspace is archived:

```
DELETE /v1/organizations/service_accounts/{service_account_id}/workspaces/{workspace_id}
```

An already-removed membership doesn't produce this status, since removal is idempotent and returns 200 in that case. A DELETE against the implicit default-workspace membership returns 200 too, as a no-op. If your script loops over a list of workspaces for one service account, have it skip the archived ones or handle the 400 that they return.